The second look in a Claude Managed Agents (beta) dynamic workflow run assigns another agent to each item to find what the first agent missed. It covers all items, flagged or not, and anything that fails review is redone and reviewed again. A system prompt requests it like this:

```text
In a run, use one agent per contract. Then have a second agent review every contract, not only the flagged ones, and look for what the first one missed. Anything that fails review is redone and reviewed again.
```

The cost is about one more agent per item, so jobs meant to be cheap or fast go without it.